Scrum master Aaliyah asks her developer whether Canopy can move twenty tickets into a sprint in one request, and whether a note can then be left on one of them.

The Canopy build plan, the JIRA-like app spec at `prompts/canopy/BUILD_PLAN.md` in the archived repository anthropics/riv2025-long-horizon-coding-agent-demo, covers both in its route map `shared/src/endpoints.ts`:

```typescript
bulkUpdate: { method: 'PUT', path: '/issues/bulk', body: BulkUpdateIssuesSchema, response: z.array(IssueSchema) },
addComment: { method: 'POST', path: '/issues/:id/comments', body: CreateCommentSchema, response: CommentSchema },
```

`bulkUpdate` takes a body with `issueIds`, an array of at least one uuid, and `update`, an `UpdateIssueSchema` object that can carry a `sprintId`. It returns an array of issues. `addComment` posts to one issue's comments path with an `issueId` and a non-empty `body`, and returns the comment as a `CommentSchema`.